**Q: I'm writing my first Claude Code plugin. Do I need to publish and install it before I can try it out?**

No. The `claude` command has two flags that load a plugin for one session only, without installing it, and plugin authors use them to test before publishing. `--plugin-dir` loads from a directory, a `.zip` archive, or a folder of plugins, while `--plugin-url` fetches a plugin `.zip` archive from a URL.

```bash
claude --plugin-dir ./my-plugin
claude --plugin-url https://example.com/a.zip
```

Both flags are repeatable, so one session can load several plugins. A plugin loaded either way is called a session-only plugin. An administrator can reject both flags with the managed `disableSideloadFlags` setting, in which case Claude Code exits `1` without starting.